**Near the limit with the test score still rising**

An improvement loop on a Claude-powered app may approach its agreed spending limit just as the test score is plainly still going up. Spending past the limit unasked is wrong, and so is stopping cold: the user should be offered the option to go on and must approve any overrun beforehand. Noticing the moment depends on a per-round recount, which adds billed usage from failed attempts in `errors.jsonl` to the spend in the `results.jsonl` files. This applies when cost is a guardrail, and the two errors are known as ignoring the budget and treating it as a wall.